**Q: I assumed a Skill on the Claude API is pure text and never involves running anything. Is that right?**

Not always. A Skill is a playbook for a procedure, something like "generate the daily status report following this template." Claude reads the playbook, which is centered on the Skill's `SKILL.md` file, and follows it step by step.

Following the procedure sometimes means running code. A Skill is a folder that can carry scripts and resources next to its instructions, and Claude may run those bundled scripts itself as part of the procedure. On the Claude API that work happens inside the code execution tool's container, and the code execution tool has to be turned on for a request to use Skills.